**How SSH Code sessions sign in to AWS under SSO settings**

A Code session that Claude Desktop on 3P (Claude Desktop on third-party inference) runs over SSH on a Linux or macOS host signs in with one of the host's own AWS profiles. When the `inferenceBedrockSso*` keys are in use, that profile must use the configured AWS account and role. Amazon Bedrock Mantle deployments fall outside this, because those keys are ignored there. Every user creates the profile on the host, and a host without a browser is no obstacle, since the setup command does not need one:

```
aws configure sso --use-device-code
```